**Adding a cost cap after a Managed Agents session exists**

Putting a spending cap on an uncapped session isn't possible in Claude Managed Agents (beta). That holds whether the session began without a cap or had one that was later taken off. The rule behind both cases concerns the `budget` field: the platform takes a non-null value for it only from a session that currently has a budget. To give a capped session more room while keeping a cap in place, replace `max_list_cost` (cents, "500" is $5) with a higher amount instead of nulling `budget`.